**Briefing: the cookbook-audit skill**

The anthropics/claude-cookbooks repository on GitHub includes a skill named cookbook-audit, defined in `.claude/skills/cookbook-audit/SKILL.md`. It audits an Anthropic Cookbook notebook against a rubric and is meant to be used whenever someone requests a notebook review or audit. An audit produces a score and recommendations for improving the cookbook.

**What comes first.** The skill marks one instruction as important: always read `style_guide.md` before conducting an audit. That file holds the canonical templates and the good and bad examples to reference. Its templates cover four areas: problem-focused introductions with Terminal Learning Objectives (TLOs) and Enabling Learning Objectives (ELOs), prerequisites and setup patterns, core content structure, and conclusions that map back to the learning objectives.

**How the audit proceeds.** The workflow has eight steps. After reading the style guide, Claude identifies the notebook, asking the user for its path if none was provided. It then runs automated checks, reviews the markdown those checks generate, and carries out a manual review against the style guide and rubric. The last three steps are scoring each dimension, generating the report, and giving specific examples of improvements, with line references, using the style guide templates.

**How the result is expressed.** The overall score is out of 20. It is built from four dimensions, each scored out of 5:

1. Narrative Quality
2. Code Quality
3. Technical Accuracy
4. Actionability & Understanding